Some applications leave the planning to Claude. The developer states what should be achieved, supplies tools that Claude can call, and writes no fixed order of steps. Claude then figures out which tools to use and how to combine them to reach the objective. A system designed this way, with a goal and tools going in and Claude's plan coming out, is what the Claude Academy course on Claude with Google Cloud's Vertex AI calls an agent.